**Q: Claude Code in auto mode hit a policy denial when it reached for our team's package registry. We trust that registry completely. Where do I say so?**

Add the registry to `autoMode.environment`. That part of the `autoMode` settings block tells auto mode's classifier which infrastructure you trust, such as repos, buckets and domains. By default the classifier trusts only the working directory and the current repo's configured remotes.

Before changing anything, read the blocked call in the conversation or under **Recently blocked** in `/permissions` to be sure it's what you intended. You can add the environment entry from the **Auto mode** tab of the `/permissions` dialog. Once it's in place, ask Claude to retry so the classifier evaluates the call again.